**Could someone outline the order of operations for wiring a plugin into a release pipeline? Just the skeleton.**

With the Claude Enterprise Plugins API, you do four things once:

1. Find the `manual` marketplace to upload into.
2. Create the plugin from your first build.
3. Check the content scan of the version you want members to be served.
4. Pin the plugin to that version. A pin is permanent and cannot be removed.

After that, a separate set of steps repeats for every build: upload it, check its scan, and set the served version.

Only a new plugin begins at step 1. For a plugin that already exists in a `manual` marketplace, whether pinned or not, first choose the version you want served, save its ID, and enter at step 3.